A customer support lead at an online retailer has approval to change how refund requests are handled, and part of the new process uses AI. Her contract developer needs instructions precise enough to build from, and she needs a way to test the result, train the team and confirm that it works after launch.

In FDE App, a plugin listed in the Claude marketplace, the "scope" component specifies and rolls out a change. Its listing says that scope produces Technical Scopes a builder can follow, eval (evaluation) plans for anything with AI in it, release gates, rollout and training plans, and checks after go-live. She would hand the Technical Scope to the developer. Because the refund process includes AI, it falls under the eval plans. Release gates, the rollout and training plans and the post-launch checks cover her remaining needs.